Finding the payment for an invoice can be done in the same query that fetches the invoice, while finding the payment for a bill cannot. According to the `tres-invoice-bill-matching` skill in the TRES Finance plugin for Claude Code, bills queried through `erpBills` return metadata such as `billNumber`, `vendorName`, `origAmount` and `dueDate` but no embedded matches, so they go straight to a fallback search. Invoices queried through `erpInvoices` can include candidates with a `score`, a `confidenceTier` and the `subTransaction`, under the field `suggestedSubTransactionMatches`.